**Q: Syntax for the LSEG option vol command? And where does the vol know-how live?**

In the LSEG Financial Analytics Plugin (anthropics/financial-services repository), the command file for `/analyze-option-vol` declares this argument hint:

```
argument-hint: "<underlying e.g. .SPX or EURUSD> [strike] [expiry]"
```

The underlying comes first, with `.SPX` and `EURUSD` given as examples, followed by the optional strike and expiry in square brackets. For domain knowledge, the command refers to a separate skill named **option-vol-analysis**, which covers vol surface interpretation and Greeks analysis. The command lays out the workflow and tool calls, and the skill supplies the background for reading the results.